**Two Python helpers for attributing EFS data to the right customer**

A platform serving many companies with Enterprise Frontier Safeguards (EFS) has to decide which customer a Safety Case or an Access Transparency record belongs to. Both helpers below work on parsed JSON. `message_log` is the platform's own log, mapping each message ID to the user profile it was sent with.

```python
def cases_for(all_cases, profile_id):
    return [
        case for case in all_cases
        if any(t.get("user_profile_id") == profile_id
               for t in case["transcripts"])
    ]

def record_owner(record, message_log):
    if record.get("user_profile_id"):
        return record["user_profile_id"]
    message_id = (record.get("resource_details") or {}).get("id")
    return message_log.get(message_id) if message_id else None
```

`cases_for` takes a list fetched with no filter. The Safety Case poll does accept a `user_profile_id` query parameter (Java: `userProfileId`; PHP: `userProfileID`; C#, Go: `UserProfileID`) that narrows results to one customer, but that filter can miss a case. Matching `transcripts[].user_profile_id` across the unfiltered list is the check against it.

What `cases_for` returns is not yet safe to display. A Safety Case that names one customer's user profile can also list other customers' messages. Before the customer sees it, the platform looks up each message ID in its log and keeps only the messages sent with that customer's user profile.

`record_owner` handles Access Transparency records, which arrive in the platform's Compliance API Activity Feed and are not delivered directly to customers. It prefers the record's `user_profile_id`. When that is absent, it treats `resource_details.id` as the message ID and matches it against the log. A record carrying neither field doesn't name a customer, and the function returns `None`.